**Decision Guide: Claude Code Got It Wrong, So What Should Change?**

This guide follows advice that Lydia Hallie of the Claude Code team published on July 7, 2026. Claude Code has two relevant settings: the model, which determines the capability range, and the effort level, which determines how much work Claude does on a request. Hallie says that most of the time users should start with the defaults and not think about either one.

1. **Check the context before touching a setting.** Ask whether the prompt is too vague, whether Claude is connected to the right tools, and whether it has the right skills. When effort is being raised on a task that shouldn't need it, the fix is often upstream, in the context, the `CLAUDE.md` file or the scoping of the task.
2. **With clear context in place, ask one question.** Did Claude not try hard enough, or did it not know enough? This heuristic picks a starting point and is not a hard rule.
3. **If it did not try hard enough, raise the effort level.** The signs are a skipped file, tests that were never run, or work that was not double-checked. This matters most when the selected effort is below the model's default.
4. **If it did not know enough, pick a larger model.** That applies to subtle bugs, unfamiliar domains and architecture decisions, to a smaller model that stays confidently wrong however much context it receives, and to cases where Claude had all the pertinent context, clearly tried and still failed. Larger models also handle ambiguity better, while smaller ones do best with specific instructions directing execution.
5. **When the work turns routine, step down.** Precisely describable edits, mechanical changes and questions about code already in context suit a smaller model, which increases speed and typically reduces cost without affecting quality.